**Q: Is CloudBees Unify just a feature flag service? That's the only context I've heard it in.**

No, it covers more than that. The Claude marketplace listing for the CloudBees Unify MCP Server describes CloudBees Unify as "a DevSecOps platform for building, releasing, and securing software." Feature flags are one part of it. The MCP server, a connector that gives AI agents direct access to the platform, also reaches CI/CD, release orchestration, and security. An agent using it can run and troubleshoot workflows, orchestrate releases, and review security findings and policy results, in addition to managing flags and their targeting.